**Would switching from local to remote sessions get me latency and spend data?**

*Local transcripts had none. I figured cloud sessions would be richer because Anthropic hosts them.*

Both families have the same gaps here. In the Compliance API, neither local transcripts (sessions on users' machines) nor remote ones (sessions in the cloud) include token usage, cost, or latency. Thinking blocks are absent from both as well, and raw file bytes are never returned.

For the spend side of your question, go to the Claude Enterprise Analytics API, which provides token usage and cost. Keep the session endpoints for what they do carry: user prompts, assistant responses, and tool calls with their results.